Getting a new ID token normally involves the user's browser visiting Claude, where the user signs in and approves your app. An app built on Sign in with Claude (beta) can obtain another ID token with no such return trip if it holds a `refresh_token` from the earlier sign-in. The operation that does this is called a refresh.